**Teaching Claude how to call the Linear API in Claude Tag**

Access to Linear is one half of the setup in Claude Tag; Claude also needs to know how to call Linear's API when it files a ticket or posts a status update. A credential provides the access, through the Linear connector. The know-how comes from a separate piece that should be added alongside the connector: the Linear plugin from Anthropic's plugin marketplace.